# Decision Guide: Call `server/discover` First, or Send the Request Directly?

A Model Context Protocol (MCP) client on version `2026-07-28` has two ways to arrive at a protocol version that a server accepts. The question arises because clients and servers MAY support several protocol versions at the same time, so a client can have more than one version to choose from.

## Option A: ask up front

`server/discover` is a mandatory RPC in MCP. A single request to it returns three things: the protocol versions the server supports, the server's capabilities, and its identity. Choose this route when you want to select a version before sending other requests, or when you also want to learn what the server can do and who it is.

## Option B: go straight to the request

Although the RPC is mandatory, a client is under no obligation to call it. The client is free to send any request directly and deal with a version error if one comes back. That error is `UnsupportedProtocolVersionError`, which a server returns when it does not support the requested version, and it lists the versions that the server does support. Choose this route when you would rather skip the extra call and your client is ready to retry.

## Comparison

| | `server/discover` first | Direct request |
|---|---|---|
| How you learn supported versions | From the discover result | From the error, if one occurs |
| Also returns capabilities and identity | Yes | The error is described as listing versions |

With the direct route, an error leads to one of two steps: retry with a mutually supported version, or surface an error to the user when there is none.